**Which part of AKS authentication does the application write?**

Only the step that talks to Microsoft Entra falls to the application. A pod on AKS (Azure Kubernetes Service) using Entra Workload Identity takes the Kubernetes-projected token from the file named by `AZURE_FEDERATED_TOKEN_FILE` and redeems it for an Entra access token, either in custom code or through the Azure Identity library. Trading that Entra token at `POST /v1/oauth/token` for Claude API access, and refreshing the result, is the Anthropic SDK's job. The handoff point between the two is the option called `identity_token_provider` in Python.